A data engineer wants to hear when the Claude Code session running his migration is done, and he assumes he has to learn a special command or tool call first.

He only needs to describe what he is waiting on, in ordinary words, to Claude in the session he is watching:

```text
Tell me when the migration session finishes what it's working on
```

Claude then sets up an idle notice, a one-time signal that the other session on the same machine has finished a turn with nothing queued or has exited. It subscribes through the `notify_when_idle` input of the `SendMessage` tool, which Claude calls itself. Claude can attach that input to a message it was already going to send, or send it alone. Both sessions need Claude Code v2.1.236 or later.